**Q: At what point can our QA person start trying prompts in a customer's linked workspace? This customer uses a key with Enterprise Frontier Safeguards.**

Once the key is attached, and no earlier. For an Enterprise Frontier Safeguards (EFS) customer who uses a key, no request should pass through the linked workspace (the Claude Platform workspace tied to that customer's user profile) until the key is in place. Test requests fall under the same rule as production ones.

You have two ways to get there with the Admin API. Include the key in the request that attaches the customer's bucket, or attach it in a later request. With the second option, QA waits for that later request, since having the bucket attached doesn't lift the restriction.